**Our app calls Claude through the OpenAI-compatible endpoint and runs nightly batches. Can both go on the customer's bill?**

Only the first. Linked billing, the beta Claude Platform OAuth feature that bills Claude API usage to a customer's own organization, covers two endpoints:

- OpenAI SDK compatibility (`/v1/chat/completions`) can bill a customer.
- The Messages API (`/v1/messages`) can too, except with billable code execution.

Message Batches and Claude Managed Agents can't bill a customer. Send the nightly batch requests as ones you pay for, with `bill_to` set to `self` in `billing_policy` or with no `billing_policy` field. An organization that Anthropic has limited to billing customers can't use those features. To ask for another endpoint, contact Anthropic support.